**Design note: what the arrival of Opus 4.8 changed in Claude Code 2.1.154**

Claude Code 2.1.154, released May 28, 2026, brought Opus 4.8. A team moving to it had four related changes to plan around.

*Effort.* Opus 4.8 defaulted to high effort. For the hardest tasks, `/effort xhigh` was the recommended step up.

*Fast mode on Opus 4.8.* It became available at a fraction of its previous cost. The trade was 2x the standard rate for 2.5x the speed.

*Fast mode on Opus 4.6.* The environment variable `CLAUDE_CODE_OPUS_4_6_FAST_MODE_OVERRIDE` was deprecated. The replacement was to switch models and then turn fast mode on:

```text
/model claude-opus-4-6[1m]
/fast on
```

Version 2.1.160 (June 2, 2026) removed the variable, which became a no-op, so setups that relied on it needed the two commands above.

*System prompt.* The lean system prompt became the default for all models except Haiku, Sonnet, and Opus 4.7 and earlier. Opus 4.8 was not among the exceptions and Opus 4.7 was, so a move from 4.7 to 4.8 changed the default system prompt along with the model. Comparisons between the two in Claude Code should account for that.

Teams that also write their own code against the Claude API got help in the same release. The `/claude-api` skill gained Claude Opus 4.8 support and guidance for migrating from 4.7 to 4.8.